**claude.ai MCP connectors in Claude Code**

claude.ai MCP connectors became usable inside Claude Code with version 2.1.46, released on February 18, 2026. MCP is the open standard these connectors are built on. A later release, 2.1.63 (February 28, 2026), added the environment variable setting `ENABLE_CLAUDEAI_MCP_SERVERS=false` for opting out of making claude.ai MCP servers available.